A data analyst wants to pull the tables out of a wiki page as structured data. He asked for the JSON form of the body, but where he expected an object he found one long piece of quoted text.

He had requested `atlas_doc_format` from Confluence Cloud. Its value is a JSON string that contains an ADF document, a structure of nodes such as `paragraph` and `table`, so it has to be parsed a second time. The confluence-api skill's endpoint reference, in Anthropic's claude-tag-plugins repository, shows how to do it with `jq`:

```
jq '.body.atlas_doc_format.value | fromjson'
```

The same rule applies when writing. If the analyst sends an edited document back, the value must be a JSON-encoded string, not a nested object, so he encodes the ADF document into a string before placing it in the request body.